`archived_at` is a field of the `ServiceAccount` object in the Claude API, the object that describes a named non-human workload identity and that Create Service Account returns. Its value is either a string in date-time format or null. When the field is set, the service account is archived. A set value looks like this excerpt:

```json
{"archived_at": "2019-12-27T18:11:19.117Z"}
```